**Q: Zoom plugin SDK upgrade workflow: steps, in order?**

The SDK Upgrade Workflow in the partner-built Zoom plugin of the anthropics/knowledge-work-plugins repository has eight steps:

1. Scope the upgrade lane, meaning the exact product and platform.
2. Locate the platform-specific RSS feed.
3. Build the release ledger, a record of the releases between the current and target versions.
4. Plan upgrade hops, the stages that the move is split into.
5. Extract required actions per hop.
6. Apply compatibility guards.
7. Validate each hop before continuing.
8. Produce the final upgrade package.

Scoping the lane comes before any releases are collected, and the upgrade package is assembled last.